To distinguish a shared desktop or window from a shared second camera, a Windows app using the Zoom Video SDK asks the share action object for its type. A desktop or window share comes back as `ZoomVideoSDKShareType_Normal`, while a second-camera share comes back as `ZoomVideoSDKShareType_Camera`. The method that supplies this value is `IZoomVideoSDKShareAction::getShareType()`, as documented in the Zoom plugin's video-sdk skill in anthropics/knowledge-work-plugins. The skill's sample code uses the result to pick an aspect mode:

```cpp
if (type == ZoomVideoSDKShareType_Camera) {
    // Camera share might benefit from pan-and-scan
    aspect = ZoomVideoSDKVideoAspect_PanAndScan;
}
```